**`model_not_found` inside a successful response, what is missing?**

*My request came back fine, so the model obviously exists. I also spotted `overloaded` and `execution_time_exceeded` in older logs. What do these three mean?*

All three describe the advisor, not the executor model that answered you. Claude's advisor tool (beta) runs a second inference server-side, the advisor sub-inference, on the model named in the tool definition's `model` field. When it fails, the `advisor_tool_result_error` reports why:

- `model_not_found`: the advisor model you configured is not available.
- `overloaded`: the sub-inference ran into capacity limits.
- `execution_time_exceeded`: the sub-inference timed out.

The Messages API request succeeded because advisor failures don't fail it. The executor was handed the error and went on with the task without further advice.